"Campaign Not Triggering" is the name of an issue in the web troubleshooting guide that ships with the virtual-agent skill of the Zoom plugin, a partner-built Claude plugin for Zoom integrations. The guide recommends two steps for it. A developer should validate the campaign's targeting rules and page conditions. The developer should also inspect network calls and config/style responses. The steps cover both how the campaign is targeted and what the page's network traffic shows.